`tres-wallets-upload`, a skill in the TRES Finance plugin for Claude Code, gives Claude regular expressions for checking hex wallet addresses. One pattern covers EVM chains: ETHEREUM, BNB, POLYGON, AVALANCHE_*, ARBITRUM, OPTIMISM, BASE, FANTOM, MOONBEAM and other EVM chains.

```
^0x[0-9a-fA-F]{40}$
```

SUI and APTOS share a longer pattern:

```
^0x[0-9a-fA-F]{62,64}$
```

The skill applies its address-format rules to on-chain wallets only and tells Claude to skip them for exchanges.